Anthropic's Claude Cowork product guide advises users to define their criteria up front when asking Claude Cowork to compare options across documents, such as vendor proposals. If the user supplies none, Claude Cowork will pick reasonable criteria itself. The guide's warning is that these may not be the ones the user would have chosen, or in its words, "they may not be your reasonable ones."